After a city clerk approves more funds for sorting public comments, the app waits for the job to restart. Usually it does, but now and then the screen waits forever.

The sorting is a dynamic workflow run in Claude Managed Agents (beta), meaning many-piece work split across threads. Raising or removing the session budget has two possible outcomes, and the app handles only one.

If the budget paused runs, each gets `workflow_run.status_running`, even one that had no thread at work. The session reports `running` again unless a call waits on your client.

If the session reported `budget_reached` but nothing paused at the budget is still waiting, the update starts nothing. "Nothing" means no run, no thread and no unread ending notice, and a notice that your interrupt holds doesn't count. The session then sends a new `session.status_idle` without `budget_reached`, which should also end the app's wait.